**We use in-app Entra ID sign-in with the `broker` flow. Why are terminal requests signed with developers' own Azure credentials?**

Claude Code in the terminal can't use the OS identity broker. With in-app Workforce Identity or Entra ID sign-in on the `broker` flow, it still uses your Enterprise Admin Console connection, but the developer's own Google Cloud or Azure credentials sign model requests until you allow browser sign-in. The rows in `/status` in Claude Code confirm this case.

To change it, allow browser sign-in. The console has a switch named **Allow Claude Code to sign in with the browser instead of the Entra broker**. Once browser sign-in is allowed, Claude Code 2.1.345 and later signs developers in with the browser. Tell developers before you make the change.